**Why does `limit=50` on the effective spend limits endpoint give me more than 50 rows back? I assumed it was a hard row cap.**

On the Claude API's List Effective Spend Limits endpoint (`GET /v1/organizations/spend_limits/effective`, Claude Enterprise organizations only), `limit` counts members, not rows. Pagination is by member, and a member can have a separate row for each limit period. Those period rows never split across pages, so a page may hold more rows than the number you passed.

With `limit=50` you get at most 50 members, together with all of their period rows. The parameter defaults to 20 and accepts values from 1 to 1000. Any code that sizes a buffer or validates a response should allow for a row count above `limit`.